**Q: Is the "Projected total" on our Claude Team Billing page the final amount we'll be charged?**

Don't treat it as final if taxes apply to you. The "Projected total" displayed on a Claude Team plan organization's Billing page is not inclusive of taxes, so applicable tax is not part of that number. When you pass the figure to whoever approves your spending, label it as a pre-tax amount. How tax is handled on the Claude Team plan varies by region, as do pricing and currency, and claude.ai/upgrade shows current pricing for your location.